`client.beta.organization.spend_limits` is the Python SDK entry point to Claude Enterprise's Spend Limits API, in the beta organization namespace. TypeScript spells it `client.beta.organization.spendLimits`, Go and C# use `client.Beta.Organization.SpendLimits`, and the `ant` CLI groups the commands under `ant beta:organization:spend-limits`. The SDKs and the CLI send the `anthropic-version` header themselves. They also request further pages as results are consumed, which makes `limit` a page size and not a ceiling on the total.